Neon, a plugin in the Claude marketplace, covers seven Neon backend services according to its listing. They are Lakebase Postgres, Managed Better Auth, Realtime, Object Storage, Functions, the Data API and AI Gateway. The listing presents these as the parts of a Neon backend that users manage with the Neon agent skills and the Neon MCP Server.